**Q: I'd rather not click through every field by hand. What are my options for getting Claude Desktop 3P values into the Enterprise Admin Console?**

There are three ways to write values for Claude Desktop on third-party (3P) in the Enterprise Admin Console:

- Enter each value in its field in the **Desktop 3P** section of **Organization settings** on claude.ai.
- Import a configuration file.
- Send the configuration as one nested JSON document through the Admin API.

The Admin API route replaces the whole configuration with that document, so it is a full replacement and not an edit of one field. These options differ from configuration on a device, where you write strings in a macOS profile or the Windows registry, or JSON in the Linux file or a bootstrap response.